# Design note: what stays in SKILL.md and what moves out

**Context.** An Agent Skill keeps its instructions in `SKILL.md`, which loads in full into the agent's context window once the skill activates. A skill can also carry other files that load only when needed. Loading context on demand in this way is called progressive disclosure. This note sets out how to divide content between the two places in a large skill.

**Budget.** The Agent Skills specification recommends that `SKILL.md` stay below 500 lines and 5,000 tokens. The test for inclusion is whether something is a core instruction needed on every run.

**What moves out.** Detailed reference material belongs in separate files under `references/` or a similar directory when the skill legitimately needs more room. Each file should come with a load condition in `SKILL.md`:

```markdown
Read `references/api-errors.md` if the API returns a non-200 status code.
```

A bare "see references/ for details" is weaker, since it gives the agent no signal for when to look.

**What stays.** Gotchas remain in `SKILL.md`. These are facts about a particular environment that contradict what one would reasonably assume, written as concrete corrections to errors the agent would otherwise commit. They differ from generic advice like "handle errors appropriately," and in many skills they are the highest-value content.

**Why gotchas are treated differently.** Placing them in a reference file is workable if the skill states when to load that file. A non-obvious problem, however, may give the agent no recognizable trigger, so the file might never be opened. Keeping gotchas in `SKILL.md` means the agent has read them before the situation arises.